**The `model` field and the prefix check**

The `model` field of a Claude API request lies outside the conversation record that a `thinking` block's `signature` holds. Changing its value between turns, say from `claude-opus-5` to `claude-fable-5-1`, is therefore not an edit to the conversation. The prefix check, which verifies that the conversation before a replayed thinking block is unchanged, never fails because of a model switch by itself. Whether the new model reads the earlier blocks is decided separately, by the model check.